A developer maintains an internal tool that both reports on and rewrites Claude's settings in Slack channels. Before rolling it out to a publishing company, she learns that its organization already has zero data retention, and she needs to know which parts of the tool can run there.

The tool calls the Claude Tag API, a beta for Claude Enterprise organizations that changes and audits the settings of Claude Tag, Claude's teammate role in Slack. Zero data retention is an example of a restricted compliance configuration. An organization with such a configuration can send only `GET` and `DELETE` requests to this API. She should sort the tool's calls by HTTP method and disable those that use any other method for this company. The permitted `DELETE` method still calls for care in a cleanup feature, since removing a channel from Claude Tag deletes its sessions and memory and cannot be undone.